A data analyst at a travel agency, Amara, exports conversation history from a booking agent built on Claude Managed Agents. To grab a long thread in one request, she asked for 5,000 events at once and wonders whether that number is allowed.

It is too high. The beta List Session Thread Events endpoint of the Claude API takes an optional query parameter called `limit`, a number in int32 format whose maximum is 1000. The largest valid request looks like this:

```bash
curl "https://api.anthropic.com/v1/sessions/$SESSION_ID/threads/$THREAD_ID/events?limit=1000" \
    -H 'anthropic-version: 2026-10-21' \
    -H 'anthropic-beta: managed-agents-2026-04-01' \
    -H "Authorization: Bearer $ANTHROPIC_API_KEY"
```

Since `limit` is optional, Amara can also omit it. For a thread with more events than one response holds, the response carries a `next_page` cursor for the following page, and that cursor is null once nothing remains.